**When asking isn't enough to end a script**

A script that must end can't depend on the agent agreeing to end it. In Claude Managed Agents sessions with async tools (beta), you can ask the agent by message to stop one piece of the primary thread's work. If the agent acts, it can look through the open scripts and end one, and the server closes that script's open calls. Nothing guarantees that it acts. The fallback is `user.interrupt`, which ends every open script of the threads it reaches.